The "NSDAP Archiv - DER SPIEGEL" plugin for Claude, which searches for members of the Nazi Party (NSDAP), comes with four tools. Its listing in the Claude marketplace on claude.com names them as follows:

```
answer_background_question
get_feedback_contact
get_membership_record
search_membership_records
```

Two of the four names refer to membership records, while the others refer to background questions and to a feedback contact.